Which Anthropic documents govern a user's data comes down to the type of plan. The Commercial Terms and DPA apply to customers on team and enterprise plans, while the Privacy Policy applies to those on consumer plans. Anthropic states this division for Claude for Google Workspace, its beta add-on for Docs, Sheets and Slides.